A standard WAV file begins with a 44-byte header, so code that streams its audio into a Zoom meeting moves past those bytes first with `file.seekg(44, std::ios::beg)` after opening the file in binary mode. Each chunk read is then sent with its byte count, sample rate and channel setting (mono or stereo), and those parameters have to match the file. This is the approach of the Zoom plugin's virtual microphone example for the Windows Meeting SDK.

```cpp
audio_sender_->send(
    buffer.data(),
    bytesRead,
    sampleRate,
    ZoomSDKAudioChannel_Mono  // or ZoomSDKAudioChannel_Stereo
);
```